**`docker compose logs sandbox` shows my self-hosted Claude Managed Agents workers exiting with a message about `CMA_DOCKER_SOCKET`. What do I set?**

Set `CMA_DOCKER_SOCKET` in `.env` to the path of your Docker daemon's socket. Workers in the Docker Compose stack run each session in a sandbox container, and a worker that can't reach the daemon's socket exits with the message you saw. With no worker polling the environment, the agent replies but its tool calls never finish. Add the line, substituting your own path:

```text
CMA_DOCKER_SOCKET=<your daemon's socket path>
```

Then apply it from the terminal that you keep for Compose commands, where `ANTHROPIC_BASE_URL` isn't set:

```bash
docker compose up -d
```